**I'm new to this. I assumed KitScout's before-you-build skill looks over my program once the code is written. Is that how it works?**

No, the timing is the other way round. The `before-you-build` skill, part of the KitScout plugin on the Claude Marketplace, is meant to be used before any code is written. Its description says it applies when the user asks to build or automate something new, and it names the kinds of thing covered: an app, a program, a bot, a script, a pipeline or an integration. Typical requests that fit are ones beginning "make a program that..." or "how do I automate...". The plugin's listing says KitScout researches first at this stage and considers every route, including not building at all.